A craft brewery's recipe-scaling tool has one model do the routine work and ask Claude Fable 5.1 for a second opinion on tricky fermentation questions. The developer upgrades the working model from Claude Opus 5.5 to Claude Fable 5.2, leaves the consulted model alone, and gets a 400 error.

This setup is the advisor tool, currently in beta: the executor does the task and the advisor is the model it consults. A Claude Opus 5.5 executor accepts several advisors, including Claude Opus 5.5 and Claude Fable 5.1. A Claude Fable 5.2 executor is stricter and accepts only Claude Fable 5.2 or Claude Mythos 5.2.

The fix is to change both names together, setting the advisor's `model` to `claude-fable-5-2` or `claude-mythos-5-2`. Claude Mythos 5.2 is limited to organizations verified through Anthropic's verification programs.